`next_page` is the cursor in the current Claude Files API list response, which has the shape `{ data, next_page }`. Send its value back as the `page` query parameter for the following page, or pass up to 100 `ids[]` to look up known files. This format applies to requests without the `files-api-2025-04-14` beta header, where `before_id` and `after_id` return a 400 error. Requests with that header get `{ data, has_more, first_id, last_id }` and page with `before_id` and `after_id`.